# Release sign-off sheet: Claude Opus 4.8 out, Claude Fable 5.2 in

Each owner confirms one line before Messages API traffic switches to `claude-fable-5-2`.

**Application lead: the Claude Opus 5 checklist is complete.** Anthropic's migration checklist for Claude Opus 5 also governs this move. Work through it with `claude-opus-4-8` as the model ID being replaced. Where its guidance differs from the Claude Opus 4.8 guidance, the latter wins.

**Evaluation owner: effort was measured again.** Effort controls how deeply Claude Fable 5.2 thinks. The value chosen for Claude Opus 4.8 isn't copied over. A fresh sweep across effort levels on our own evals sets it.

**Agent owner: conversations in flight survive.** Claude Fable 5.2 reads the thinking blocks left by Claude Opus 4.8 turns, so open conversations retain their reasoning. The tool loop returns every `thinking` block unmodified with the tool results, even when a block is empty.

**Platform owner: `speed` was audited.** Claude Opus 4.8 rejects `speed: "fast"` with an error, whereas Claude Fable 5.2 can serve such a request in fast mode at fast mode prices. The parameter is removed unless fast mode is a deliberate choice, and it never appears on a retry to Claude Opus 4.8. Calls without it are unchanged, because fast mode is opt-in.

**Cost owner: short prompts were reviewed.** The minimum cacheable length for prompt caching falls from 1,024 tokens to 512. Prompts in that range can create cache entries without any code change.

**Capacity owner: Priority Tier was addressed.** Claude Opus 4.8 supports it and Claude Fable 5.2 doesn't. If we hold a Priority Tier commitment, a separate capacity plan is attached.